The `first_match` and `layered` policy modes of the Claude apps gateway give different results for a user in both `no-web` and `opus-users` under these policies:

```yaml
managed:
  policy_mode: layered
  policies:
    - match: { groups: [no-web] }
      cli:
        permissions: { deny: ["WebFetch"] }
    - match: { groups: [opus-users] }
      cli:
        availableModels: [opus, sonnet]
    - match: {}
      cli:
        availableModels: [sonnet]
        enforceAvailableModels: true
```

With `first_match`, the default, `availableModels` is just `sonnet`. With `layered`, which needs Claude Code v2.1.316 or later on every replica, it is `opus` and `sonnet`. Either mode leaves `WebFetch` in `permissions.deny` and `enforceAvailableModels` at `true`.